A lawyer newly assigned to a publisher's dispute with its printer is unsure how hard the next letter should hit and whose name belongs at the bottom. Earlier letters from a predecessor sit in the file.

The posture step of the demand-intake skill, in the litigation-legal plugin of Anthropic's claude-for-legal repository, raises both questions. It asks whether the tone should be measured, assertive or aggressive, which depends on the relationship, the amount and whether litigation is likely. It also asks who signs: the user, the client, the GC, or instructed solicitor/counsel.

The skill's instruction to Claude is "Don't assume." Claude is told to read the prior demand correspondence in the matter file if there is any, because it establishes the register. The predecessor's letters therefore inform the tone discussion for the new one.